**Q: Which tools in the MuleSoft MCP server relate to policies and controls? I'd like the exact names.**

Eight of the tools shown on MuleSoft's Claude marketplace listing concern policies or controls. Five have "policy" in the name: `apply_policy_to_instance`, `check_policy_conformance`, `create_automated_policy_strategy`, `delete_automated_policy_strategy` and `fetch_automated_policy_template`. The other three refer to controls: `check_control_scope_targets`, `create_control` and `fetch_control_ruleset`. All of them belong to the MuleSoft MCP (Model Context Protocol) server, whose Govern feature is described in the listing as applying and enforcing policies across an organization's full landscape.